**The "Guidance:" bullet in the S&P Global equity research tear sheet**

A bold **Guidance:** prefix opens the first earnings bullet of the S&P Global equity research tear sheet whenever management issued forward guidance. The tear-sheet skill gives this example: "**Guidance:** FY2026 EPS of $19.40–$19.65, implying 9–10% growth; organic revenue growth of 6–8%." The skill's stated reason is that guidance is the single most actionable forward-looking data point for an analyst and should not be buried among operating highlights.